A gardening writer has run her newsletter for years, and her account is cluttered with abandoned drafts, an old welcome series and labels she no longer uses. She wants to clear them out.

Her newsletter is on Kit, an email marketing service for creators, and the Kit MCP from the Claude marketplace gives Claude direct access to her Kit account. Its deletion tools include:

```
delete_broadcast
delete_custom_field
delete_sequence
delete_sequence_email
bulk_delete_tags
```

`delete_broadcast` removes a broadcast, and `delete_custom_field` removes a custom field. For the old welcome series, `delete_sequence` deletes a sequence, while `delete_sequence_email` deletes a sequence email. Her unused labels are tags, which `bulk_delete_tags` removes in bulk.